A medical monitor learns that her trial has been halted early while several participants still have unresolved side effects, and she wonders what work continues. The clinical-trial-protocol skill in Anthropic's anthropics/healthcare repository specifies procedures for the period after early termination.

Enrolled participants continue safety follow-up per protocol or on an abbreviated schedule. Adverse events are followed to resolution or stabilization, and participants are encouraged to complete a final safety visit. The team collects all data up to the termination point, completes entry of the available data, and performs the final database lock. All available data are then analyzed, and a final study report is prepared and submitted to FDA and the institutional review board (IRB). Results are posted on ClinicalTrials.gov per 42 CFR Part 11, if applicable.